**Inventory: what the Claude API adds to an async tools request**

Async tools on the Claude Messages API let an application answer a slow call with a *running result* (a `tool_result` with `status: "running"`) and deliver a *late result* for the same call afterward. Claude sees slightly more than the application sent. The additions are listed here.

| Addition | Where it goes | Input tokens? | Application's job |
| --- | --- | --- | --- |
| Short text | Running results and late results | Counted | None |
| One or two tokens per line of output | Late results | Counted | None |
| A short paragraph, which might be added when the wait tool is in `tools` | System prompt | Not counted, but it takes up some context window | None |

The second row scales with line count. A late result that carries a 300-line stack trace gains 300 to 600 input tokens from that rule, while a 3-line summary gains 3 to 6.

**The reference inside the added text**

The text in results assigns each async call a short reference. Four properties define it:

- Its only consumer is Claude.
- It differs from the call's `id`. The application still matches results to calls through `tool_use_id` and neither sends nor parses the reference.
- It can surface. Claude may mention it in a response or in thinking, where any reader, including the application's users, can see it.
- It proves nothing about authenticity. Text that quotes a reference is not thereby shown to be a real result.

An application therefore needs no code to write or read any of these additions. Its token estimates should include the first two rows, and its context window estimates all three.